After a reorganization at an engineering consultancy, Helen has to detach one department's workspace from a federated access policy in the firm's Claude organization. She does not want to retire the policy itself.

Her tool is Remove Federation Rule Workspace, in the Federation section of the Claude API's beta organization reference. The policy is a federation rule, and the path carries two IDs, one for the rule and one for the workspace:

```
DELETE /v1/organizations/federation_rules/{federation_rule_id}/workspaces/{workspace_id}
```

Among the 13 Federation endpoints, this is the only one that uses the **DELETE** method; the others use **GET** or **POST**, and issuers and rules are archived with **POST**. Helen's request requires an OAuth access token with the `org:admin` scope, from `ant auth login --scope org:admin` or a workload identity federation rule. Admin API keys are not accepted.